The brand team gave Hana a vector logo, and she encoded the SVG straight into her server's configuration. Her flashcard tool for language students still opens in Claude without that logo.

File format is the cause. Her tool is an MCP App, an interactive interface that appears in a Claude conversation, and a declared app icon has to use one of two prefixes: `data:image/png;base64,` or `data:image/jpeg;base64,`. Claude removes an inline SVG entry from `serverInfo`, the object whose `icons` list holds the declared icon.

Hana exports the logo as a PNG and builds the entry from that file in TypeScript:

```ts
import { readFileSync } from "node:fs";

const icon = {
  src: `data:image/png;base64,${readFileSync("icon.png").toString("base64")}`,
  mimeType: "image/png",
};
```

She then lists `icon` in `icons`. A JPEG would also qualify. Declared icons aren't available in every organization or conversation.